A developer runs `ant profile activate production`, yet the active Anthropic profile name still resolves to `staging-profile`. The command only writes the one-line `<config_dir>/active_config` file, which `ant auth login` also writes when given a profile name or when the file is missing. That file is the middle step of the Claude SDK's resolution, ahead of the fallback name `default`. An environment variable comes before it and wins when set: `ANTHROPIC_PROFILE`.